Reconciling a bill against returned text can reveal output tokens with no matching words. One cause on the Claude API is a partway refusal in a non-streaming request that uses the server-side fallback beta. The refusing model's partial work never reaches `content`, and the model that takes over does not get it either, yet it is charged. What you receive is the `fallback` blocks, which mark each handover, and then the new model's answer; enabling Resumable Messages changes the rules on which blocks remain. The charged tokens are itemized in `usage.iterations`.